Someone logging what `claude-opus-5-6` reasons between tool calls has two things to request from the Claude API: the thinking mode itself, and thinking blocks that contain printable text. Adaptive thinking is chosen with `"type": "adaptive"`. Printable text comes from `"display": "summarized"`, after which the words are available in Python as `block.thinking`. Both entries belong to a single dictionary passed as the `thinking` parameter:

```python
response = client.messages.create(
    model="claude-opus-5-6",
    max_tokens=16000,
    thinking={"type": "adaptive", "display": "summarized"},
    messages=messages,
)
```